To get data out of a web dashboard during a Claude Cowork task, the user writes an ordinary instruction in Cowork, for example one starting "Open the customer health dashboard in Chrome, pull every account showing yellow or red...". The parts that need a browser, such as opening the dashboard and reading the accounts, are passed by Claude to Claude in Chrome. The data then returns to Cowork for the rest of the work. A login-protected dashboard requires a session that the user has already authenticated.